Falling back to an older Fable won't clear a retention-related error. An organization on zero data retention that sees `400 invalid_request_error` from Claude Fable 5.2 gets the same response from Claude Fable 5.1 and Claude Fable 5, unless Anthropic has expressly authorized ZDR for Claude Fable 5.1. The requirement behind this on Claude Fable 5.2 and Claude Fable 5.1 is 30 days of data retention, which comes with their status as Covered Models.